Human judgment, human experience and an understanding of the real problem to be solved are what remain for people once architecture arguments are handed off. This is the opinion of Pooja Brown, CTO of Tribe AI, as she expressed it to Anthropic. Her example was the debate over building software as a monolith or as microservices, one of the debates that she said "have become Claude's problem."